An operations engineer is writing internal notes for colleagues who will ask Claude to build and export spreadsheets of analyzed data. She wants the exact names of the tools Claude might call, so people recognize them when they appear.

The Rippit plugin on the Claude marketplace includes these worksheet tools:

```
create_worksheet
create_worksheet_template
describe_worksheet_template
list_worksheets
enrich_worksheet
get_enrich_status
update_enrichment
export_worksheet
add_formula_column
read_formula_syntax
```

Rippit lets Claude enrich worksheets and export them for use in other tools, and the names reflect that: three concern enrichment (`enrich_worksheet`, `get_enrich_status`, `update_enrichment`), two concern templates, two concern formulas (`add_formula_column`, `read_formula_syntax`), and `export_worksheet` concerns export. She can copy the list into her notes under the heading for Rippit worksheets.